Watching a sample run, a QA analyst sees the agent's request for GitHub's API turned down and starts drafting a bug report.

The rejection is the `openshell-policy/` demo in Anthropic's `claude-quickstarts` repository working as intended. `make demo` shows example.com approved and then promoted, and api.github.com rejected as `outside_ceiling`, meaning outside the signed boundary that policies must fit within. That rejection appears twice at most, because the breaker stops a session at three. The run also shows a second session that needs no proposal, and a shrink dry run. `make status` and `state/ledger.jsonl` show every decision.

The ledger may also hold decisions with code `gateway_draft`. OpenShell drafts a rule for every denied connection; these drafts are rejected unread, do not count toward the breaker, and are expected.